Kwame listed `../web` in the committed `.claude/settings.json` of his API package so that Claude Code could change frontend files. The edits work, yet Claude ignores the frontend team's conventions and never uses their component skill.

This is how the `additionalDirectories` setting behaves. A directory added through it is readable and editable, but its CLAUDE.md and `.claude/rules/` files do not load. Its skills load only when the setting is placed in `.claude/settings.local.json`, and only in Claude Code v2.1.349 or later.

To get the component skill, Kwame puts the entry in `packages/api/.claude/settings.local.json`:

```json
{
  "permissions": {
    "additionalDirectories": ["../web"]
  }
}
```

That file does not bring in the CLAUDE.md or rules. For those he has to add the directory with `--add-dir` or `/add-dir` and set the `CLAUDE_CODE_ADDITIONAL_DIRECTORIES_CLAUDE_MD` environment variable, which has no effect on directories listed in the setting.